**Worked Example: One Question, Two Possible Answers**

An employment attorney is running the `investigation-query` skill from the employment-legal plugin in Anthropic's claude-for-legal repository. Following the argument hint "[matter name] [question]", the attorney gives the name of the matter and then the question:

```
/employment-legal:investigation-query [matter name]
What did the respondent say about the December team dinner?
```

Before any substantive work, the skill has Claude load the `internal-investigation` reference skill and run Mode 3 (Query). That reference skill is where the full process for querying a log is written down, together with the rules for citations and the gap-flagging templates.

**Case A: the log covers the dinner.** Suppose the investigation log has entries that record the respondent's account of that evening. Claude is told to answer from the log and to cite the log entry IDs. The instruction uses the word "always", so the citation requirement is not reserved for long or contested answers.

**Case B: the log has nothing relevant.** Suppose no entry bears on the question. The skill tells Claude to state that explicitly, using this form:

"I have not seen any information on [topic] in this investigation log ([N] entries reviewed)"

The placeholder [topic] takes the subject of the question, here the respondent's statements about the December team dinner, and [N] takes the number of entries that Claude reviewed. Claude is then told to offer to flag the missing information as a gap. The instruction is to offer the flag, which leaves the attorney to accept or decline it.